Suppose an application on Amazon Bedrock (`bedrock-runtime`) runs Claude Sonnet 5 and needs to add system instructions after a conversation has started. That model cannot take them in the middle of the conversation, so the developer either uses the top-level `system` field or moves to a supported model. The same two options apply to any other model lacking the capability, which is called mid-conversation system messages and is offered on select models through Bedrock's InvokeModel API.